A dozen developers have asked Aisha, who administers the cluster, for edit rights in the namespace where Claude agent sessions run, so that they can debug on their own.

That namespace holds the environment key for Claude Managed Agents self-hosted sandboxes, installed with the `cma-sandboxes` chart. Whoever holds the key can read every session in its environment and post tool results to it. The key sits in a Secret that only the dispatcher pod mounts, yet each of these rights can give its holder the key:

- reading or changing Secrets (the same Secret holds `ANTHROPIC_BASE_URL`, which decides where the dispatcher sends the key)
- creating pods, or any object that makes them
- changing a running pod
- running a command in the dispatcher's pod, or adding a debug container to it

Aisha grants these rights in this namespace to as few people and service accounts as she can.